The visual tools of the copilot-kit-ag-ui quickstart, a finance chat app on Claude Managed Agents and CopilotKit, are render-only. Their result is the rendering itself, meaning the chart that the user sees. For that reason each handler in `backendTools`, the tool list given to the AG-UI adapter, ignores its input and returns a "rendered to the user" ack. The agent supplies the starting numbers for a chart, and from then on the sliders recompute everything client-side, with no further agent turn.